**How to give a member billing access on a Claude Enterprise plan without making them an Owner**

This how-to applies to organizations on Claude Enterprise plans, where a custom role can carry admin permissions. An admin permission gives access to one specific administrative area, such as billing or privacy, and the member who has it does not need to become an Owner. Suppose a colleague should be able to see billing and has no reason to see analytics.

1. Go to Organization settings > Roles. Custom roles are edited there, including their admin permissions.
2. Edit the custom role that is meant for the colleague and open its Admin permissions tab. The tab sets access separately for each administrative area.
3. Set Billing to "Can view."
4. Set Analytics to "No access."

The result matches the screenshot that Anthropic published with its changelog entry "Grant admin permissions without making someone an Owner," in which a custom role's Admin permissions tab has Billing at "Can view" and Analytics at "No access." A member with a role configured this way has view access to billing and none to analytics, and has not been made an Owner.

Billing is only one of the areas that can be granted. Anthropic also names privacy as an area that a custom role on an Enterprise plan can open to a member, and any such change to a role starts from the same place, Organization settings > Roles.